A busy founder selling coffee subscriptions dreads a setup tool that asks one question at a time, and he can't answer half of them anyway. `/scaffold-commerce-agent`, the command in the commerce-builder Claude Code plugin (GitHub repository anthropics/commerce-agents) that scaffolds shopping and merchant agents, tells Claude to ask all twelve interview questions in one message. The answers come prefilled from whatever he typed after the command and from the repo, and Claude is to say what it inferred.

He may skip a question. A skipped one takes its default, and that default is listed as an assumption when the plan is played back for his yes before code is written. One question can come earlier: if his words leave the role open (shopping agent, merchant agent, or both), the command asks for it first, because the role selects which reference files are read.